A team migrating a documentation site has 1,400 exported pages and two GitHub repositories, one for the frontend and one for the build scripts. They want an agent to work across the material, and had planned to merge the repositories into one and attach every page to a single run.

Claude Managed Agents (beta) attaches such material to a session as resources, and its limits change both halves of that plan. Multiple GitHub repositories per session are supported, so the merge is unnecessary: each repository can be its own `github_repository` resource.

Files have a ceiling. A session can hold at most 999 file resources, so 1,400 separate `file` entries will not fit in one. The team could split the pages across two sessions of 700 files each and attach both repositories to each session.